# Wait, fail, refuse, or cancel: how self-hosted Claude Managed Agents reacts at a limit

Reaching a limit on a self-hosted Claude Managed Agents server doesn't always produce an error. The outcome differs by setting, so knowing the reaction helps you trace a symptom back to its cause.

**Work that waits.** A dynamic workflow run is a run that starts multiple agents. Once it has `workflows.max_live_threads_per_run` agents at the same time (64 by default), its remaining agents wait.

**Work that fails.** The same run ends in an error if it requests more agents in total than `workflows.max_agents_per_run`, whose default is 1000.

**Work that is refused.** Three limits block something new from starting:

- A session with `workflows.max_open_runs` runs open gets no further run. The default of 10 is also the highest value allowed.
- An agent can't start another subagent when its session holds `limits.max_live_subagent_threads` threads (default 25, range 1 to 4000). A thread counts until it is archived or terminated, even while idle. Agents of workflow runs are left out of this count.
- A client that opens an event stream past `limits.max_streams_per_session` receives a `429` error. The default is 64, counted on each server for a session and its threads together, and `0` lifts the limit.

**Work that is cut short.** The server cancels a model call after `limits.model_call_timeout` (`20m`), a span that includes retries. It abandons a single attempt when the model's response delivers nothing for `limits.stream_idle_timeout` (`5m`). An MCP tool call is given up after `limits.mcp_call_timeout`, which is `4m` until you raise it for slower tools.